A Claude Enterprise administrator who wants a control to apply to "just these three members" or "everyone except contractors" is probably missing a piece of structure. Almost all controls, including surfaces, connectors, governance and caps, attach to named sets of members and not to individuals, although a few settings are ceilings for the whole organization. The likely fix for such a subset is to add a new group.